A failed start, in Claude Code's research preview fullscreen rendering, is a crash that happens before the session has started successfully. Success means two things in order: the session draws its first frame, and then it either stays up for 10 seconds or the user ends it with `/exit`, Ctrl+C, or Ctrl+D. After such a crash, Claude Code opens the next session on that machine in the classic renderer. This fallback applies from v2.1.236, and a session run with `CLAUDE_CODE_NO_FLICKER=1` still renders fullscreen.